The claude-api skill, also called the Claude API skill, captures the details that make code for the Claude API work well. In an article titled "Claude API skill now in CodeRabbit, JetBrains, Resolve AI, and Warp," Anthropic announced that those four companies were bundling the skill. The stated aim was to give developers production-ready Claude API code wherever they build, inside tools they already use.